Every Monday a bench immunologist retypes the same summary of his project into a new chat, then skims journal listings by hand, and when a new model is released he has no way to judge it. The Claude Academy course AI Fluency for Scientists (beta) has learners build something for each of these chores. One is a workspace where Claude already knows their research, so they stop explaining it. Another is an agent that finds the new papers in their field and reports to them every week. The third is a five-task benchmark, a small set of test tasks that shows whether a new model is better at their own work. He would finish the course with all three in hand.